The tax-season-organizer skill in Anthropic's small-business plugin tells Claude to always note the safe harbor rule in its output. That rule defines the minimum total of estimated tax payments needed to avoid underpayment penalties, and one of its two tests is based on the prior year's tax liability. The skill also says that the user's accountant should confirm the prior-year tax figures.